The Slack connector, which lets Claude search a connected Slack workspace, was available at its October 1, 2025 launch to Claude Team and Enterprise plan customers who had installed Claude in the Slack app. Setup has two stages. Admins must first enable the connector for their organization, and users can then set it up in the "Connectors" tab of their Claude settings.